Loading external content into a Zoom Virtual Agent knowledge base is followed by ongoing maintenance: stale entries are reconciled, sync errors are monitored, and the sync is then run again on the release cadence. That work makes up the fifth and sixth steps, the final two, of the Virtual Agent Knowledge Base Sync Pipeline, a use case that the partner-built Zoom plugin for Claude includes in the GitHub repository anthropics/knowledge-work-plugins.